**`network-quality-change` (Zoom Video SDK for Web)**

`network-quality-change` tells a Zoom Video SDK for Web app that network quality has changed. Its payload carries `userId`, `type` and `level`. The `type` is 'uplink' or 'downlink'. The `level` runs from 0 to 5, where 0 is unknown, 1 is bad and 5 is excellent. In the Zoom plugin's event-handling guide, the example shows a network warning when `level <= 2`:

```javascript
client.on('network-quality-change', (payload) => {
  const { userId, type, level } = payload;
  // type: 'uplink' | 'downlink'
  // level: 0-5 (0=unknown, 1=bad, 5=excellent)
  
  if (level <= 2) {
    showNetworkWarning(userId, type);
  }
});
```